A novelist works through her manuscript chapter by chapter with an editing assistant built on the Claude API, all in one long conversation. The developer can see that around chapter thirty the exchange will no longer fit in the context window, the maximum amount Claude can take in at once. His stopgap is to drop the oldest messages, which throws away the early discussions about plot and voice entirely.

Compaction is intended for conversations likely to reach or exceed the context window limit. Earlier context is summarized into a compaction block, and this happens server-side, so the developer does not write his own summarizer.

One warning applies: correct handling of `response.content` is critical when compaction is in use. The developer should review how his conversation loop treats that field against the compaction requirements before relying on the feature.